A backend developer using Claude Desktop on third-party (3P) has plugins from two catalogs. Those from an Anthropic marketplace stay current in her local Code sessions, while one from a friend's marketplace has sat on an old version for weeks. She reinstalls it by hand to get fixes.

The difference is each marketplace's auto-update default. It is on for most of Anthropic's marketplaces and for Anthropic's list of plugins. In Claude Desktop 20.24353.0 or later, it is also on for marketplaces added in Claude Code's managed settings, unless their `ref` is a full commit SHA. For other marketplaces, including her friend's, it is off.

She can turn on auto-update for that marketplace herself. Claude Code's managed settings can also turn it on, and so can the settings of a repository that she trusts. Claude Code then updates those plugins without asking or telling her.